**When queued plugin analytics leave a Claude Code session**

Once a hundred analytics rows are waiting in a Claude Code session, they are sent immediately. Short of that, rows go out a few seconds after the first one was queued, and whatever remains is sent when the session ends. Every send is a single POST to the event-logging ingest, authorized by the session's own credential through `$.session.authorize()`, looked up afresh per batch. This batching is how the built-in `telemetry` mod delivers what plugins record with `$.telemetry`.